Seating charts for weddings are drafted by `claude-opus-4-7` in a planner's app, and speeches are polished by `claude-opus-5`. The developer has been pasting each draft into a separate call to `claude-sonnet-5-6` for direction and would like that to happen inside a single request.

The Claude API advisor tool (beta, `betas=["advisor-tool-2026-03-01"]` in the Python SDK) does this: the executor, the request's `model`, consults an advisor model mid-generation. `claude-sonnet-5-6` works as advisor for nine executors: `claude-haiku-4-5`, `claude-sonnet-4-6`, `claude-sonnet-5`, `claude-haiku-5-5`, `claude-opus-4-6`, `claude-opus-4-7`, `claude-opus-4-8`, `claude-sonnet-5-5` and `claude-sonnet-5-6`.

The seating feature is covered by that list, and the speech feature is not. `claude-sonnet-5-6` is invalid as advisor for `claude-opus-5-6`, `claude-opus-5-5`, `claude-opus-5` and every Fable or Mythos executor, and an invalid pairing returns `400 invalid_request_error`. For speeches, `claude-opus-5-5` or `claude-fable-5` is an accepted advisor.